On a seat-based Claude Enterprise plan, analytics cost and usage figures cover usage credits and nothing more. Usage-based Enterprise plans are the ones those reports apply to, showing token usage and cost over time per user and for the organization. Engagement and adoption data has no such split, since every Enterprise plan gets it from the Claude Enterprise Analytics API.